When a user asks what share of all pipeline or won business Common Room sourced, the available answer is outcome figures next to an activity trend, marked as correlation. When the user names 10 or fewer opportunities and asks whether Common Room got there first, a contact-level check is possible, provided action logs are enabled, and it covers only workflow actions. In the roi-attribution skill of the Common Room plugin, the broad case is Path C and the named-opportunity case is Path B.